**What a paid plan adds when speaking to Claude**

Two more models and every connected tool are what a paid plan adds to spoken conversations with Claude. The extra models are Claude Opus and Claude Sonnet. Without paying, a user has Claude Haiku and a single connected tool, such as Slack or Gmail, while the full set of available languages is already part of the Free plan. This split applies to Claude's voice mode under the July 23, 2026 beta update.